# Review comments on a proposal: Claude Code behind our existing LLM gateway

**Proposal:** "Put our current LLM gateway between Claude Code and the provider so developers stop holding provider keys."

*Approved.* This is what a gateway is for: a proxy run by the organization, to which developers authenticate instead of carrying provider credentials. It gathers authentication, usage tracking, budgets and audit logging in one place that we control. Claude Code works with an existing LLM gateway or API gateway as an alternative to Anthropic's Claude apps gateway. Please note in the plan that Anthropic does not endorse, maintain or audit gateway products from others.

**Proposal:** "Later, have the gateway send some Claude Code requests to non-Claude models."

*Remove.* Anthropic does not support routing Claude Code to non-Claude models, whichever gateway is used.

**Proposal:** "The whole client setup is this one line, and the company pays for usage."

```bash
export ANTHROPIC_BASE_URL="https://llm.example.com"
```

*Changes needed.* This line supplies no gateway credential and no company sign-in. For a developer with a saved claude.ai login, that login remains the active credential. Requests would route through our gateway, but the subscription's usage limits and billing would apply. Add a gateway credential so that usage is billed to our provider account.

**Proposal:** "Block all other outbound traffic from Claude Code, since the gateway carries everything."

*Changes needed.* The gateway routes model API requests. Claude Code still contacts Anthropic directly for version checks and downloads, outside the gateway path, so the network has to keep egress to the required domains.